A road-race registration site lets a logged-in runner attach a Claude account. The runner's Claude email address differs from the one on her race profile, and the developer is unsure which account the callback handler should update.

When a logged-in user adds Sign in with Claude (beta), Step 5, which creates or links the account, skips the email lookup. The handler stores the ID token's `sub` claim on the account that started the request. `sub` is the identifier that stays the same each time a person signs in to one OAuth app. If another account already has that `sub`, the handler shows an error instead.

Cleanup follows either outcome. When the runner submitted the form, the server stored her account ID, `state`, `nonce` and the code verifier. After linking the account or showing the error, it deletes those values so that nobody can reuse them.